Kwame, a longtime TypeScript developer, opens a ported library and winces at function names full of underscores. He asks whether he should restyle them and reorganize the folders.

For the port of toml 0.10.2, the run1-toml Translation Rulebook in anthropics/code-migration-kit-with-claude-code says no to both. Output paths are fixed:

```
toml/<name>.py -> src/<name>.ts
toml/__init__.py -> src/index.ts
```

Names are fixed as well. All function, class, method and parameter names are preserved exactly from the Python code, including snake_case, and there are no renames. The rulebook's reasoning is one sentence: "Parity debugging beats TS style." Parity refers to the port matching the behavior of the original. Under this rule a Python name such as `dump_value` keeps its underscore in TypeScript.